**Do I store the identity token for Claude in a Kubernetes Secret and mount it?**

*First time doing Workload Identity Federation on EKS.*

Use a projected volume, and Kubernetes places the service-account token in the pod for you. Define a volume such as `anthropic-token` with a `serviceAccountToken` source for the Claude API audience, then mount it read-only. These are the relevant parts of the Pod spec:

```yaml
volumes:
  - name: anthropic-token
    projected:
      sources:
        - serviceAccountToken:
            audience: https://api.anthropic.com
            expirationSeconds: 600
            path: token
containers:
  - name: app
    image: your-registry/inference-worker:latest
    env:
      - name: ANTHROPIC_IDENTITY_TOKEN_FILE
        value: /var/run/secrets/anthropic.com/token
    volumeMounts:
      - name: anthropic-token
        mountPath: /var/run/secrets/anthropic.com
        readOnly: true
```

With `mountPath: /var/run/secrets/anthropic.com` and `path: token`, the file lands at `/var/run/secrets/anthropic.com/token`. That full path is the value of `ANTHROPIC_IDENTITY_TOKEN_FILE`, from which the Anthropic SDK reads the token.